Going from a described idea to a hosted, published website takes four jobs: design, writing, hosting and publication. One Claude marketplace listing says that its plugin handles all four once the user has described the site, and that the last of them, publication, happens "on your approval", that is, with the user's consent. The plugin making this claim is Sitelas.